A tool that reports on a job's status gives an application a second route for output in the Claude Messages API. Suppose a data import's summary arrives after its async call already has a final result. The closed call accepts nothing more, so the summary must be dropped from the request, and Claude doesn't receive it. A later call, such as one to the status tool, can return the summary as its own result. Sending it on the closed call instead causes the 400 error `was sent after the call ended`.